Writing a curl command isn't the only route to halting an agent on a self-hosted Claude Managed Agents server. Where the server's console displays risk detection, an agent that hasn't been archived or paused can be stopped from the browser. Find it under **Agents** and open it. Before acting, read the agent ID in the URL, because a pause ends session sandboxes and unpausing won't restore files outside a `/workspace` volume. With the ID verified, click **Pause agent** and confirm the action.